**Q: If I approve a buy list in the Small Business plugin, does Claude just go ahead and place the orders?**

No. Approving what to buy and approving the paperwork are separate steps. The inventory-planner skill in Anthropic's Small Business plugin (GitHub repository anthropics/knowledge-work-plugins) has a reference file, `po_drafting.md`, that covers turning an approved buy list into purchase orders and vendor emails. It puts a gate in front of both documents: Claude is told to produce neither without the owner's explicit yes. The file gives one reason for each. A purchase order commits the owner's money, and a vendor email goes out under the owner's name. In the file's worked example, the email drafted to an owner's sales rep is held for his approval before sending.